# Worked Example: Matching Zoom Contact Center Names to Their Surface

A developer reading unfamiliar Zoom Contact Center web code finds these four identifiers and needs to know where each belongs:

```
engagement_ended
onEngagementStatusChange
video-force-end
task-created
```

The Web Reference Map in the contact-center skill of the Zoom plugin, a Claude plugin kept in Anthropic's knowledge-work-plugins repository, answers the question for all four.

**`engagement_ended`** is a Campaign SDK event. According to the map, the Campaign SDK has six events: `open`, `close`, `show`, `hide`, `engagement_started` and `engagement_ended`. The underscore is a useful clue, since only the last two names contain one.

**`onEngagementStatusChange`** also mentions an engagement but belongs to a different surface, the Contact Center App. The map lists it as one of three engagement events there, alongside `onEngagementContextChange` and `onEngagementVariableValueChange`. The same group holds two engagement APIs, `getEngagementContext` and `getEngagementStatus`. In this group the APIs start with `get` and the events start with `on`.

**`video-force-end`** is a video client event, as its prefix suggests.

**`task-created`** is harder to place, because nothing in the name refers to video. The map nevertheless lists it with the video client events. The complete list is `video-start`, `video-end`, `notification-join-call`, `video-click-end`, `video-force-end` and `task-created`.

The four identifiers thus come from three surfaces: one from the Campaign SDK, one from the Contact Center App and two from the video client. All four are events. The map links Zoom's primary documentation for further reading, including https://developers.zoom.us/docs/contact-center/web/campaigns/, https://developers.zoom.us/docs/contact-center/web/video/ and https://developers.zoom.us/docs/contact-center/web/sdk-reference/.